Brief Claude as one would brief a chief of staff, Anthropic says, and it sends the work either to a new thread or to one that already exists. Oversight is possible at two levels: the main project chat for monitoring and guiding progress, and each individual thread for examining and steering the details. This arrangement, in which threads carry out the work and a coordinator directs them, is the structure of the redesigned Claude projects in Claude Code.